**`row.group.tags` and `row.cost.amount` in Python**

`row.group.tags` holds the tag value of a Usage and Cost Analytics API cost row grouped by `tags.claude_apps[cost_code]`, and `row.cost.amount` holds the cost in cents. A row's `group` looks like this:

```json
{ "tags": { "claude_apps": { "cost_code": "CC-4410" } } }
```

With the Python SDK, read it as follows:

```python
tags = row.group.tags or {}
cost_code = tags.get("claude_apps", {}).get("cost_code")
print(f"{cost_code}: {row.cost.amount} cents")
```

The grouping is in beta for eligible Claude Enterprise organizations.